Mei represents a tooling vendor in a Model Context Protocol (MCP) working group. She wants her opinion to carry weight, so she plans to say what share of the market her company holds and how much it spent building its product.

Both figures are barred by the MCP Antitrust Policy. The policy governs Project Meetings, its term for project-related or sponsored meetings, conference calls and other forums. In them, participants must not discuss or exchange information on an individual company's market share, whether for one product or for all products. They also must not discuss an individual company's current or projected cost of procuring, developing or manufacturing any product. The rule applies "in fact or appearance", so a conversation that merely seems to cover these subjects is also prohibited. Mei makes her case without either number.